A sales coordinator keeps pasting email threads into Claude so that it can help prepare her weekly account notes. Her IT team announced that Claude can now read work mail and calendars, yet she has seen no sign-in prompt and wonders whether she must download something.

Nothing needs to be installed. Her company deployed the local Microsoft 365 connector, a server that is part of Claude Desktop on 3P and calls Microsoft directly from her device. After the configuration is deployed, the connector appears on the **Plugins** page in Claude Desktop, under **From your organization**. Sign-in starts when she selects **Add** there, and she then signs in to Microsoft Entra on the device.

The connector activates only from managed configuration. Users cannot add it themselves until an administrator has deployed its entry.